Section 3 of the claude-tag-plugins Individual Contributor License Agreement v2.2, titled Grant of Patent License, gives Anthropic and recipients of software it distributes a perpetual, worldwide, non-exclusive, no-charge, royalty-free patent license that is irrevocable except as Section 3 itself states. The license is to make, have made, use, offer to sell, sell, import, and otherwise transfer the Work (the products Anthropic owns or manages). It applies only to patent claims licensable by the Contributor that are necessarily infringed by the Contribution alone or by its combination with the Work to which it was submitted.